The third tip in the `/debug` skill, part of the Engineering plugin in Anthropic's knowledge-work-plugins repository, is "Include context". It gives two sample statements that a user might add to a problem description: "This works in staging but not prod" and "Only affects large payloads". According to the skill, a detail of that kind "narrows things fast."